**Advisor (Claude Managed Agents)**

An advisor is a model that a Claude Managed Agents session can have in addition to the agent's own model. It is at least as capable as that model. The session's primary thread consults the advisor mid-turn, at moments like planning or a final review. Each consultation bills at the advisor's rates. Anthropic described session advisors in its Claude Managed Agents announcement of August 7, 2026.